To learn whether your gateway, proxy or library alters conversations in a way that invalidates Claude's earlier thinking, you need the Claude API to report a failed prefix check as an error, whichever model the test uses. One setting gives the error on all Claude models with preserved thinking: run the tests with `prefix_mismatch_behavior` given the value `"error"`.